**My agent runs an instrumented build script via Bash. Where do the script's spans end up?**

They land under the tool call that launched the script. When trace-context propagation is enabled in a Claude Agent SDK run, the Claude Code CLI forwards `TRACEPARENT`, the variable holding the W3C parent trace context, to every Bash and PowerShell command it runs. If a command started through the Bash tool emits its own OpenTelemetry spans, those spans nest beneath the `claude_code.tool.execution` span that wraps the command. Your build script's spans therefore appear within the agent's trace. The `claude_code.tool.execution` span is part of beta tracing, so its name may change between releases.